To save time, the developer of a battery-research literature digest reused the Claude API's twelve-model list of "replies that can be turned down" for a new deployment on Amazon Bedrock (bedrock-runtime). The copy is wrong by one entry.

The list concerns classifier refusals in the Messages API. These are successful responses with `stop_reason` set to `refusal`, returned when a safety check declines the request. Amazon Bedrock (bedrock-runtime) lists eleven of the Claude API's twelve models, and the missing one is Claude Mythos 5. What remains is Claude Fable 5.2, 5.1 and 5, Claude Mythos 5.2 and 5.1, Claude Opus 5.6, 5.5 and 5, Claude Sonnet 5.6 and 5.5, and Claude Haiku 5.5.

Claude Mythos 5 keeps its entry on Amazon Bedrock, Claude Models on Google Cloud and Microsoft Foundry (hosted on Anthropic). Claude Platform on AWS and Microsoft Foundry (hosted on Azure) don't list it.